**When I list the RBAC Groups that have Claude Code managed settings, the highest-precedence group comes first, correct?**

Correct. In the beta Claude API, the endpoint named List RBAC Group Claude Code Managed Settings returns its groups ordered with the highest precedence first. The request is a `GET` on the collection path, with no group ID in it:

```
GET /v1/organizations/claude_code/managed_settings/rbac_groups
```

What it lists is the RBAC Groups that have Claude Code managed settings. The group at the start of the result is therefore the one with the highest precedence among them, and precedence descends as you read further down the list.